**Attorney-client privilege and Claude Cowork**

In the CIO FAQ of its Claude for legal adoption roadmap, Anthropic says that privilege protection "rests on access control and data handling." It names three supports and describes one practice that firms usually add themselves.

The first support is access control. Claude Cowork, Anthropic's desktop application, reaches document management systems (DMS) such as iManage, NetDocuments, and Box, among others, through Model Context Protocol (MCP) connectors. Each connector authenticates as the end user and respects entitlements at the matter and folder level. Cowork therefore sees only what that user can already open. According to the FAQ, Cowork's connectors honor the access controls that the firm has already configured in its DMS or matter management system.

Training policy is the second support. The FAQ states that Anthropic does not train on customer data. Asked directly whether a firm's data is used to train Claude's models, it answers no: Anthropic does not train on inputs or outputs from Enterprise Plan accounts that use Claude.ai or Cowork.

Retention is the third. Enterprise plans support custom data retention for both Claude.ai conversations and Cowork sessions. In its answer about Zero Data Retention, the FAQ puts a figure on this and says that custom retention windows for those two surfaces can be configured down to 30 days.

The remaining piece belongs to the firm. Firms that work with privileged content typically pair these controls with their own policies on which matters and which document types can be processed.